How many words fit in a 1M-token context window depends on the Claude model. Some models hold about 750k words in that space, while others hold roughly 555k words, or about 2.5M Unicode characters. The larger word count belongs to earlier models, and the smaller one applies to the current tokenizer, which arrived with Claude Opus 4.7.